# Worked example: a developer meets an organization-provided server

Priya's company lists a server named `records` under `managedMcpServers`, the Claude Code managed setting (v2.1.259 or later) that gives every user remote MCP servers. The company has not deployed `managed-mcp.json`, the file that would take exclusive control.

**She inspects it.** In `/mcp`, `records` is listed under **Managed MCPs**. Both `/mcp` and `claude mcp get` shorten its URL to the host, as in `https://records.example.com/…`. `claude mcp get` also prints header names such as `X-Records-Key` but leaves out their values. The values are not secret from her, though: anyone able to read the managed settings on the machine can see them there.

**She tries to override it.** Her project's `.mcp.json` also defines `records`. The provided server is used, since it takes precedence over a same-named server in project, local or user scope. When she adds her own entry called `records`, Claude Code saves it but doesn't use it while the provided one exists. A plugin server or claude.ai connector aimed at the same URL would yield to the provided server too.

**She tries to delete it.** `claude mcp remove` reports that the server is provided by the organization. She can neither edit nor remove it.

**She stops it from loading.** Turning it off in `/mcp` disables it for her alone. A matching `deniedMcpServers` entry in her user settings also blocks it, as would one in managed settings.

Two controls have no effect on `records`. Leaving it out of `allowedMcpServers` changes nothing, because provided servers skip that allowlist, and it keeps loading if `strictPluginOnlyCustomization` locks the `mcp` surface.